Whoever deploys a Java endpoint for Claude Managed Agents (beta) webhooks has to make the signing secret available to `client.beta().webhooks().unwrap(...)`, the method that checks each webhook's signature and timestamp. If the Anthropic Java SDK client is built with `AnthropicOkHttpClient.fromEnv()`, the secret comes from an environment variable of the process. The variable to set is `ANTHROPIC_WEBHOOK_SIGNING_KEY`.

```java
// Process started with ANTHROPIC_WEBHOOK_SIGNING_KEY set
var client = AnthropicOkHttpClient.fromEnv();
```